**Is there any way to order food through Claude if I'm in India?**

Yes. Zomato has a listing in the Claude marketplace, where it is described as a "Fast & easy online food ordering and delivery service." The integration is the Zomato MCP server, which gives Claude a set of tools for working with Zomato's ordering service. According to the listing, that server "brings India's largest food ordering experience directly into Claude." The "largest" description is the listing's own claim about Zomato. The page includes an "Add to Claude" link, and it presents the integration as a way to handle food ordering from within Claude itself.